# Worked example: borrowing patterns for a recurring analyst report

Suppose a developer wants an agent that reports on company filings and wants readers to see where each claim came from. The Managed Agents quickstarts in Anthropic's claude-quickstarts repository are complete, runnable apps, each pairing a real product surface with Claude Managed Agents: agents Anthropic runs for you, with server-side sessions, sandboxed tools and an event stream for your app. Three of them offer patterns to study.

**Step 1: read the documents once.** The `knowledge-wiki/` quickstart distills a corpus into a versioned memory store in one dynamic workflow run (extractors, a resolver, analyzers, an organizer). Later questions are answered from this wiki at a lower per-question cost, and each fact has `[source | as-of]` provenance. Its example data room is the 2024 Squarespace / Permira take-private, fetched from public SEC EDGAR filings.

**Step 2: add a second reader.** The `roadtrip-planner/` quickstart, a Next.js chat for national park trips with no chat framework and no database, has a `multiagent` coordinator that passes its draft to a reviewer agent on the same event stream. It also demonstrates `agent_with_overrides` for a per-session model override, `injection_location` for placing vault credentials at a header or in a JSON body, and `event_deltas` streaming through a thin SSE proxy.

**Step 3: prepare for unattended runs.** The run steps of `daily-brief/`, which posts a weekday brief to Slack, keep a bookmark per source instead of using "the last 24 hours", and a ledger against repeats. A source that could not be read is reported as unreadable rather than as a quiet day. The agent re-reads a read-only preferences store every run, and the sandbox never sees the Slack token, which is a vault credential.